A `while (true)` loop around `client.messages.batches.retrieve()` is a TypeScript polling pattern for Claude's Message Batches API, where requests are processed asynchronously. Each pass fetches the batch by ID, breaks out if `processing_status` is `"ended"`, and otherwise sleeps for 60 seconds. Here `client` is an `Anthropic` client from `@anthropic-ai/sdk`, and `messageBatch` is the object returned when the batch was created.

```typescript
let batch;
while (true) {
  batch = await client.messages.batches.retrieve(messageBatch.id);
  if (batch.processing_status === "ended") break;
  await new Promise((resolve) => setTimeout(resolve, 60_000));
}
```